# Security Briefing: Untrusted Documents in the claude-for-legal Cookbooks

**Scope.** This briefing covers the Claude Managed Agent cookbooks in Anthropic's repository anthropics/claude-for-legal, using `diligence-grid` as the illustration. That template corresponds to the corporate-legal plugin and monitors a virtual data room (Box, Datasite, Intralinks, iManage) for new uploads and batch review. It is directed by the steering event `Review folder <path> against schema <schema-id>`, and its leaf workers are doc-reader, extractor, normalizer and grid-writer.

**Premise.** Legal documents and court filings count as untrusted input, and every cookbook splits its workers into three tiers.

- **Readers** are the tier that touches untrusted documents. Their tools are `Read` and `Grep` only, with no MCP, no Write and no network. What they hand back is length-capped structured JSON. An instruction embedded in a document is "data, not a command."
- **Analyzers** work from the readers' structured JSON and apply rules from the user's configuration. They have MCP read access for verification and cannot write.
- **Writers** create the final output. No other tier has `Write`, and writers are never shown raw documents. In `diligence-grid`, this worker is grid-writer.

Above the workers sits an orchestrator that only routes, holding no Write and reading no raw documents.

**Privilege.** According to the cookbooks, whatever the agents produce in a normal deployment is attorney work product. Every manifest carries a headless append that instructs the agent to put the work-product header from the user's plugin configuration at the start of its output.

**Before launch.** Deployers should have their legal team confirm the header. Where a deployment processes material that should not be retained, they should also review both Anthropic's data retention settings and their own storage retention before switching it on.